**`claude_survey_responses_exported` (Claude Compliance API)**

`claude_survey_responses_exported` is an activity type returned by `GET /v1/compliance/activities`, the Compliance API's activity feed. It records that an organization admin downloaded the responses to an in-app survey as a CSV file. Two fields describe the download. `survey_id` is the tagged ID of the exported survey, in the form "srvy_01HX...". `response_count` is the number of submitted responses that the export included. The object's schema name is `ClaudeSurveyResponsesExported`.

```json
{
  "type": "claude_survey_responses_exported",
  "survey_id": "srvy_01HX...",
  "response_count": 42
}
```

This excerpt omits `actor` and the other common fields.